Position-based attribution, also called U-shaped, is one of the models for crediting a conversion covered by the performance-report skill in Anthropic's marketing plugin. It assigns 40% of the credit to the first touch, 40% to the last touch, and splits the remaining 20% among the middle touches. The model is best for valuing both discovery and conversion, and its limitation is somewhat arbitrary weighting. The skill suggests it as a reasonable middle ground for most B2B companies.